# Questions and answers on the Zoom plugin's Events endpoint inventory

**Where is the inventory, and what is it built from?**
It is the file `skills/rest-api/references/events.md` inside the partner-built Zoom plugin, in Anthropic's knowledge-work-plugins GitHub repository. The endpoint methods and paths are generated from the `paths` object of Zoom's official API Hub OpenAPI document, which the file mirrors: https://developers.zoom.us/api-hub/events/methods/endpoints.json.

**How large is the Zoom Events API in this inventory?**
It lists 90 endpoint operations, 52 path templates and 17 tags, where a tag is a named group of operations.

**How are the operations spread over the tags?**
Sessions is the largest tag with 15, followed by Video On-Demand with 9, Ticket Types with 8 and Reports with 7. Events and Exhibitors have 6 apiece. Event Access, Hubs, Speakers and Tickets each have 5, while Attendee Actions and Video On-Demand Registrations each have 4. Files has 3, and Co Editors, Emails, Registrants and Videos have 2 each.

**What are the three Files operations?**
Every one is a POST:

```
POST /zoom_events/files
POST /zoom_events/files/multipart
POST /zoom_events/files/multipart/upload
```

The first (`uploadEventFile`) uploads an events file, the second (`uploadMultipartEventFile`) uploads events multipart files, and the third initiates and completes the multipart file upload.

**What are the two Emails operations?**
Both are GET requests:

```
GET /zoom_events/events/{eventId}/email_types
GET /zoom_events/events/{eventId}/email_types/{emailTypeId}/send_status
```

The first, `listEmailTypes`, lists the email types of an event. The second, `listEmailSentStatuses`, lists the sent status of event emails.